**I've got a list of every Claude API cost technique: tool search, compaction, code execution and so on. Should I implement them all?**

Expect most of them not to fit. Profile your workload first to see where the cost actually sits, then pick levers that match. The worked example in Anthropic's cookbook shows how this goes: most techniques didn't earn a place. Its tool schemas were too small for tool search to pay off (below roughly 10K schema tokens, the search step is overhead). Its loops were too short to benefit from context editing or compaction, and it had no numeric work for code execution to take on. The levers that came closest on cost each lost a correct answer.